**Which endings come from my own settings?**

*Debugging a colleague's TypeScript service on the Claude API. Logs show a mix of `end_turn`, `stop_sequence` and `max_tokens`. I took all three to mean Claude was done. Wrong?*

Only `end_turn` says that Claude finished its response naturally. The other two `stop_reason` values mean that generation ran into something the developer configured on the request.

With `stop_sequence`, the output reached a custom stop sequence. With `max_tokens`, the output reached the `max_tokens` limit, and the remedy is to increase that limit or to use streaming.

```typescript
if (response.stop_reason === "max_tokens") {
  console.log("Hit the limit - increase max_tokens or use streaming");
}
```

For your logs, compare the `max_tokens` entries with the limit your colleague set, and the `stop_sequence` entries with the custom sequences in use.